An anchor activity, in English language arts rule R5 of Anthropic's `k12-lesson-differentiation` skill, is a standard-aligned task for early finishers that is not busywork. It should connect to the lesson's ELA strand, for example through independent reading or a writer's notebook extension. The activity is written student-facing in `shared.anchor_activity`, appears in the teacher plan, and is printed on all three student materials. The rule treats an anchor activity that exists only as a description in the plan as a failure.